**I'm new to this and a bit nervous about letting a model triage our alerts. What's a sensible first step that won't blow up on me?**

Start with a single detection rule. Anthropic's Zero Trust for AI agents guide suggests choosing one noisy rule already known to have a high false positive rate. Connect a frontier model to that rule's alert stream, give it read-only access to the underlying data, and have it produce a structured disposition each time the rule fires. For two weeks, measure how often it agrees with a human reviewer. Move on to the next rule only if that agreement rate is tolerable. The guide explicitly warns against trying to automate the whole queue at once.